The investment committee prompt in the Claude Cookbook notebook "Claude Skills for financial applications" is written for `pptx`, Anthropic's PowerPoint skill. It opens with the slide count of 5, gives every slide a title, content and layout, and closes with an overall design instruction. An excerpt, with the figures left out:

```text
Create a 5-slide investment committee presentation:
Slide 2 - Portfolio Overview:
- Title: "Portfolio Performance Summary"
- Two-column layout:
Left - Key Metrics:
Right - Bar chart of top 5 holdings by value:
Use professional investment presentation design.
```